**Access Transparency and the Compliance API as CMEK requirements**

Access Transparency approval is one of three organization-level requirements for using customer-managed encryption keys (CMEK) with Google Cloud KMS in Claude. Anthropic grants that approval to the organization. The other two are settings: the Compliance API has to be on, and CMEK itself has to be turned on for the Anthropic organization. All three belong in place before the setup begins.